An unreleased API feature has its own branch under the rules that the Claude SDKs and the CLI share, and hand-written work for the feature targets that branch. These branches get force-pushed. The CLAUDE.md file of anthropics/anthropic-sdk-typescript therefore tells contributors to rebase with this command:

```sh
git rebase --onto <new-base> <old-base-sha>
```